Each step of a solar installer's quote depends on the previous one: roof size sets panel count, panel count sets the inverter, and the inverter sets the price. A developer proposes a strong Claude model as coordinator, with cheap workers handling the steps.

That is the orchestrator pattern, where a frontier model plans and delegates work to cheaper workers, and it is the wrong choice here. When work is one dependent chain, or fits in a single context window, the orchestrator pays for a plan, a handoff and a merge that a single model gets for free. In every such case that Anthropic measured, the coordinator's model alone at lower effort came out ahead.

The quote tool should run that one model and sweep its effort downward against real quotes. Orchestration buys something only when there are many independent pieces to hand off.